Applications that must respond immediately in real time, routine jobs as simple as basic classification, and environments working under strict token budgets share one piece of advice in Anthropic's "Building Effective AI Agents" guide. For all three, the guide says not to use the workflow in which a generator drafts content and an evaluator sends back feedback until quality standards are met. That workflow is the evaluator-optimizer pattern.